**So I've got Claude Sonnet 5.5 grinding through a giant repo by itself, and it's decent but misses stuff. What happens if I keep Sonnet and add a smarter coordinator?**

In Anthropic's internal defect-search benchmark on Claude Managed Agents, that change added 7.1 points (95% interval 4.6 to 9.7). The task was finding 130 planted defects in about 22 million tokens of Python, scored by mean F1, a balance of precision and recall. Claude Sonnet 5.5 alone scored 0.760 for $103 USD per run. A Claude Opus 5.5 orchestrator at `high` effort, calling Claude Sonnet 5.5 subagents once per part, scored 0.831 for $139 USD. That pairing also came in 0.4 points above Claude Opus 5.5 alone at `medium`, with an interval from 1.1 lower to 1.9 higher, while costing 31% less.